**How does a session know which tool call my result answers?** *Experienced with tool use, new to Claude Managed Agents. I was about to match on the tool's name.*

The link is an ID. A `user.custom_tool_result` event in Managed Agents (beta) points at the call it answers through `custom_tool_use_id`, which holds a value such as `sevt_abc123`. The output of your tool goes in `content`, an array of blocks, and `is_error` is a boolean:

```json
{
  "type": "user.custom_tool_result",
  "custom_tool_use_id": "sevt_abc123",
  "content": [{ "type": "text", "text": "Order 4417 shipped on Tuesday" }],
  "is_error": false
}
```

Tool-result events are not accepted in `initial_events` at session creation, so send this one to the existing session in the `events` array of a SendEvents request.